Usage that has already happened can't be discounted afterward, so timing matters for a customer who holds an existing discount. That customer should talk to an Anthropic or Google Cloud account representative first and start setup only after that. The rule applies to Claude Models on Google Cloud (Anthropic managed), where Anthropic runs the Claude API and Google Cloud handles access and billing.